A restaurant chain's C# ordering assistant uploads a daily specials PDF to Claude each morning. The sheet is irrelevant by the next day, and the developer tracks in a home-made table which uploads are still current.

The Claude Files API can give each upload its own lifetime. In the Anthropic C# SDK (`client.Files`, 12.41.0 or later, no beta header), `ExpiresInSeconds` on `FileUploadParams` sets when the file expires. The value is a whole number of seconds between 3,600 (1 hour) and 7,776,000 (90 days), counted from the upload. One day is 86400:

```csharp
FileMetadata temporary = await client.Files.Upload(new FileUploadParams
{
    File = new BinaryContent
    {
        Stream = File.OpenRead("doc.pdf"),
        FileName = "doc.pdf",
        ContentType = new("application/pdf"),
    },
    ExpiresInSeconds = 86400,
});
```

The expiry can't be changed later, and a message that references the expired file fails.